Gareth runs a nightly script that launches Claude Code with `--mcp-config` to supply the servers the job needs. One night a configuration mistake caused a server to be skipped, and nobody was watching to notice. He wants the script itself to catch a server that never loaded.

When Claude Code runs with `--output-format stream-json`, it reports a skipped `--mcp-config` entry in the `mcp_server_errors` field of the `system/init` event. MCP servers give Claude Code access to tools, databases and APIs through the Model Context Protocol, and this field lets scripts detect that one of them did not load. Gareth adds `--output-format stream-json` to the run, has his script read the `system/init` event, and makes the job fail when `mcp_server_errors` reports a skipped entry. One configuration error that makes Claude Code skip a server is a JSON entry with a `url` but no `type`, since a missing `type` is read as stdio.